Merging repeated facts into a single table, breaking one oversized file into parts and correcting routing all change where content lives in a Claude-powered app. They are the moves to make when eval transcripts show that existing material is not being reached by the model, a case in which piling on more of that material is the wrong fix. The `/claude-api hillclimb` workflow groups these moves as reorganizing and prescribes them for failures in the structural bucket.